To keep an intern's experiments cheap, a museum audio-guide developer wrote a script that tallies tokens and warns when a workspace gets expensive. Claude Platform on AWS has spend limits built in.

With the Admin role, she opens `platform.claude.com/spending/spend-limits` in the Claude Console. Limits are monthly, sit below the usage tier's spend cap, and are in US dollars at list prices.

A limit requires at least one email recipient. An address in **Email recipients** under **Organization limit** satisfies this for both kinds of limit. For a workspace limit alone, a recipient under **Workspace limits** is sufficient.

For the intern's workspace, she picks it from the dropdown menu under **Workspace limits**, then clicks **Set limit** or **Adjust limit** beside **Monthly spend limit**. An organization-wide limit uses the same buttons under **Organization limit**. Spend can take about 2 hours to update, and any overshoot is billed.